A knitter who codes is building a pattern-abbreviation explainer. Her first Claude API call through an SDK returns 401 `authentication_error`, and she wants the shortest way to a working credential.

There are two standard fixes. One is to set the `ANTHROPIC_API_KEY` environment variable. The other is to sign in with the `ant` command-line tool and then create the SDK client with an empty constructor, passing no credential in code:

```bash
ant auth login
```

Later she tests a raw HTTP call with an OAuth token and pastes the token into `x-api-key`. The 401 returns, because an OAuth bearer token sent in that header is refused. For raw HTTP, the token belongs in the `Authorization` header:

```
Authorization: Bearer <token>
```

A 401 is not retryable, so the header has to be corrected before she sends the call again.